**What does it take for Claude Security to label something Critical?**

All of the following must hold. The issue is exploitable over the network by anyone. The attacker needs no login, no action by a victim, and no special conditions. A successful attack lets them both read and change data. The typical case is unauthenticated remote code execution in an internet-facing service. A serious issue that requires a login or a victim's action, or that lets data be read but not changed, is rated High instead. Claude Security, in beta for Enterprise plans, sets severity per finding from exploitability in your codebase, using the project's threat model.